Someone who knows the Python call `client.beta.organization.retrieve()` or the CLI command `ant beta:organization retrieve` might expect the same verb in Go. Both fetch details about the Anthropic organization itself from the Claude Admin API endpoint `GET /v1/organizations/me`. The Go SDK uses a different word for that request: the organization info method is called `Get`.

```go
client.Beta.Organization.Get(ctx)
```